Sending a cease-and-desist letter begins a dispute that may not settle cheaply, and it can backfire in two further ways. Assertions that are overbroad or made in bad faith can be turned against the sender, with §43(a)(1)(B) claims, Rule 11 sanctions and attorneys' fees under the Lanham Act / Copyright Act as the named risks. The recipient can also bring a declaratory judgment action where it chooses, and one with ample funding can select a hostile forum. These warnings, together with a notice that the text is only a draft for attorney review, appear in the pre-delivery gate of the `cease-desist` skill in Anthropic's ip-legal plugin (claude-for-legal repository).